**Q: What are the competencies in the AI Fluency Framework? I remember three words starting with D and I think that's all of them.**

You are one short, because the AI Fluency Framework has four competencies: Delegation, Description, Discernment and Diligence. Claude Academy's course on teaching AI Fluency builds its teaching approaches around these four. The linear approach takes them in that order, starting with Delegation and finishing with Diligence. The non-linear approach starts with any of them and moves flexibly among them, while the focused approach picks a single competency and goes deep into it. The two-loops approach teaches the framework as nested strategic and tactical processes.